`docker build --platform=linux/amd64 --provenance=false` is how the Google Cloud example builds the Claude apps gateway image, which uses the `linux-x64` glibc binary. The platform flag is there because Cloud Run requires linux/amd64. The provenance flag avoids a buildx OCI image index, which Cloud Run rejects. The built image is then pushed to Artifact Registry:

```bash
docker build --platform=linux/amd64 --provenance=false \
  -t "${REGION}-docker.pkg.dev/${PROJECT_ID}/claude-gateway/gateway:<version>" .
docker push "${REGION}-docker.pkg.dev/${PROJECT_ID}/claude-gateway/gateway:<version>"
```